Knowing that a call to the Claude API never connected is often not enough; a useful log entry also records the cause. In the Anthropic PHP SDK, the cause of a connection failure or timeout can be retrieved from the caught `Anthropic\Core\Exceptions\APIConnectionException`.

```php
// $e is a caught APIConnectionException
$cause = $e->getPrevious();
if ($cause !== null) {
    echo $cause->getMessage();
}
```

The check matters because there may be no underlying exception, in which case `null` comes back. The method that retrieves it is `getPrevious()`.